**Q: Long chat replies annoy me. Can Claude for Manufacturing just save my quote to a file and tell me where it is?**

Not under the quote-build skill. It tells Claude to print every document that it produces in the reply, in full. Saving a copy as well is fine in Word or Excel format, never `.txt`, but a file in place of the reply is ruled out. The skill's reason is that the person reads the reply, where the delimited blocks and outbound checks live, so a document only on disk has been neither seen nor checked.

Two related rules apply. A record handed to another skill is saved and summarised, never pasted as raw YAML. The name on an approval is asked for, never taken from the account.